A replayed history can span several turns, and only the latest should decide whether a Claude Managed Agents (beta) client stops. The TypeScript reference custom tool loop handles this by undoing an earlier finish whenever later activity appears:

```typescript
done = false; // on session.status_running, user.message or user.define_outcome
```

A session that has been terminated or deleted needs different handling: the loop discards the tool calls it still had pending by running `calls.clear()`. The events that trigger that are `session.status_terminated` and `session.deleted`.